`upstream.allowed_ips` is the `mcp-proxy` setting in the Claude Enterprise MCP tunnel stack that lists the IPv4 addresses or ranges that the proxy can connect to. Its default is three private ranges: `10.0.0.0/8`, `172.16.0.0/12`, and `192.168.0.0/16`. A list that you set takes the place of the whole default list and isn't added to it. For that reason, include every private range that your other MCP servers use along with any new entry.